Whether a Slack search needs the user's consent depends on where it has to look, according to the slack-search skill of the Slack plugin in anthropics/knowledge-work-plugins. A search that must reach private channels, direct messages (DMs) or group DMs along with everything else requires user consent, and the tool for it is `slack_search_public_and_private`. When public channels alone are enough, no user consent is required, and the tool to call is `slack_search_public`.